**Visier integration in the Claude marketplace: how many tools, and what are they called?**

Eight. The Visier listing in the Claude marketplace names these tools:

```
search_metrics
search_analytic_objects
search_dimensions_for_metric
search_dimensions_for_analytic_object
search_filter_dimension_members
search_analytic_object_properties
aggregate_metric_values
list_analytic_object_property_values
```

Six of the names begin with `search_`. The remaining two are `aggregate_metric_values` and `list_analytic_object_property_values`. These tools belong to an integration for asking Vee questions about your people and work data in Visier, and the listing says that using it requires a Vee subscription.